**Three async jobs finished out of order. Do I need to sort the results to match the order in which Claude made the calls? And I assume log output that trickles in after a job's final result can go in as a follow-up?**

Sorting isn't needed, and the follow-up isn't allowed. With async tools on the Claude API, a late result is a `tool_result` block sent after a call was first answered with `"status": "running"`. Those blocks can be in any order among themselves, and each carries the `tool_use_id` of its own call. The ordering rule that does apply is the one for every `user` message: all `tool_result` blocks come before any text.

Once you send a call's final result, send nothing more for that call. Drop any output that arrives later.